Someone on a logistics startup's team switched a workspace's storage last week, and the on-call engineer searches Cloud Audit Logs to see when it happened. No entry turns up, and he suspects a broken filter.

The gap is expected. On Claude Models on Google Cloud (Anthropic managed), some changes made on the Claude Console's Data retention page aren't recorded by Cloud Audit Logs. This is the page used to set up Enterprise Frontier Safeguards (EFS), which is in beta. The unrecorded changes are:

- changes to storage destinations
- changes to the policy for new workspaces
- changes to a workspace's storage, its key, or Anthropic Human Review (review of prompts and responses by a small, specialized Anthropic team)

His missing storage change falls in the third group, so adjusting the log query won't bring it up.